**PHP project, Claude API: what belongs at the top of the script, and what has to be installed before it works?**

Install two packages in one Composer command: Anthropic's PHP SDK, `anthropic-ai/sdk`, and version 7 of Guzzle.

```bash
mkdir claude-quickstart && cd claude-quickstart
composer require "anthropic-ai/sdk" "guzzlehttp/guzzle:^7"
```

Open `quickstart.php` with the Composer autoloader, then import three classes:

```php
<?php
require 'vendor/autoload.php';

use Anthropic\Client;
use Anthropic\Messages\Model;
use Anthropic\Messages\TextBlock;

$client = new Client();
```

`Client` sends the request, `Model` supplies constants such as `Model::CLAUDE_OPUS_5_6`, and `TextBlock` lets you pick out the text blocks of Claude's response with `instanceof`. The namespaces differ: `Client` is directly under `Anthropic`, and the other two are under `Anthropic\Messages`. Run the script with `php quickstart.php`.